The Arborgold migration from SQL Server to Amazon Aurora PostgreSQL, run with Caylent Accelerate, finished in about 220 hours, according to Anthropic's Caylent case study. Done by hand, the work would have taken roughly 2,600 hours, and the case study reports the difference as a 90% cut in engineering hours. Active procedures were translated 66% faster than with the general-purpose AI tools tried without Accelerate, and Arborgold's projected database costs fell 77%.